# Reading a Chat's Messages with the Compliance API

Anthropic's Compliance API documents an endpoint named "Get chat messages". It works on one chat at a time and retrieves two things for that chat: its message history and its file metadata. The request uses the GET method with this path:

```
GET /v1/compliance/apps/chats/{claude_chat_id}/messages
```

The segment in braces, `claude_chat_id`, is the placeholder for the identifier of the chat being requested. Whichever chat it names is the chat whose history and file metadata are retrieved.

## The message object

The reference for this endpoint describes an object called `MessageListResponse`. The name contains the word "List", but the object is defined as "A single message in a chat conversation." One `MessageListResponse` therefore corresponds to one message and not to the whole conversation.

## What changes when `deleted_at` is set

A chat has a field named `deleted_at`. This field belongs to the chat rather than to the individual message, yet it governs what four of the message's fields hold. When the chat's `deleted_at` is set, those fields take the following values:

| Field of `MessageListResponse` | Value when the chat's `deleted_at` is set |
|---|---|
| `content` | an empty list |
| `files` | null |
| `generated_files` | null |
| `artifacts` | null |

The four fields are not emptied in the same way. Only `content` remains a list, with nothing in it, while `files`, `generated_files` and `artifacts` are each null.